**`tool_result`: answering a text editor `view` command**

A `tool_result` block returns file contents to Claude after a `view` command from the text editor tool. The application reads the file itself, then sends a new Claude Messages API request. That request repeats the same `tools`, the original user message, and the assistant turn with the `tool_use` block, followed by a `user` message holding the result. Its `tool_use_id` equals the `id` of the `tool_use` block. In the Python SDK:

```python
client = anthropic.Anthropic()

response = client.messages.create(
    model="claude-opus-5-6",
    max_tokens=1024,
    tools=[{"type": "text_editor_20250728", "name": "str_replace_based_edit_tool"}],
    messages=[
        {"role": "user", "content": "Can you fix the syntax error in primes.py?"},
        {
            "role": "assistant",
            "content": [
                {
                    "type": "tool_use",
                    "id": "toolu_01AbCdEfGhIjKlMnOpQrStU",
                    "name": "str_replace_based_edit_tool",
                    "input": {"command": "view", "path": "primes.py"},
                }
            ],
        },
        {
            "role": "user",
            "content": [
                {
                    "type": "tool_result",
                    "tool_use_id": "toolu_01AbCdEfGhIjKlMnOpQrStU",
                    "content": "1: def is_prime(n):\n2:     return n == 2",
                }
            ],
        },
    ],
)
```